# Exploit chains and why they are hard to trace

In an exploit chain, an attacker connects several individually minor weaknesses until they form a route to something serious. Anthropic reported in October 2026 that organizations in Project Glasswing, its limited access program for defenders of critical infrastructure, shared one observation: existing cybersecurity tools can spot a single vulnerability in a silo, while chains are much harder to follow.

Time is part of the difficulty. Booz Allen, which builds and deploys technology for defense, civil, national security and commercial missions, runs security assessments for a fixed period. It used Claude Mythos Preview to review far more software than such a window would normally allow and to identify weaknesses that could be strung together. Anthropic notes that wider coverage alone would not be enough, because real attacks usually chain small weaknesses across code, configuration, identity and deployment settings, and tracing those links by hand across a large portfolio is slow even for a skilled operator.

Two cases show flaws spread across components. At Comcast, Claude Mythos Preview identified an authentication vulnerability that no single defective component caused. It came from multiple systems and assumptions interacting, each of which looked correct when reviewed independently, and the model found it by maintaining context across code, configuration and application behavior.

In Booz Allen's work, a Claude Mythos-class model found an unprotected security key used by code that runs at power-on. The protective setting was switched off when the key was first saved, the code writing the key to hardware passed the setting along uncorrected, and a separate safeguard that could have locked it afterward was never turned on. The model followed that one setting through two programs in two different languages and confirmed that nothing ever locked the key.